With no organization filter, a Compliance API request for remote sessions (Cowork sessions in Anthropic-managed cloud environments) covers all of the child organizations readable by the key. A caller that wants sessions from only some of them names those child organizations in the request, with a ceiling of 500 values. On `GET /v1/compliance/apps/sessions/remote`, the array parameter that carries those identifiers is `organization_ids[]`.